An engineering lead at a small recruiting firm oversees two ways for staff to link their Zoom accounts to the firm's interview tools. One teammate suggests skipping the forged-request check on one of them to save time, and the lead wants a clear rule.

The best practices in the OAuth skill of the Zoom plugin, a partner-built Claude plugin in Anthropic's knowledge-work-plugins repository, give one: always use the `state` parameter for User OAuth and Device Flow. `state` prevents Cross-Site Request Forgery (CSRF). In the attack the guide describes, an attacker without that check can trick a victim into visiting the callback URL with the attacker's code, which links the attacker's Zoom account to the victim's app account. With `state`, the app generates a random value, stores it, receives it back from Zoom in the callback, and rejects the request if the values don't match.